The catalog refresh in the `seo-ai-visibility` skill of Anthropic's Small Business plugin gives Claude a firm rule for rewriting listings: "Never invent product facts." Dimensions, materials, compatibility, certifications and country of origin must come from the existing product data or from the owner. When one of these is missing, Claude is to write around the gap and flag it, for example "compatibility list needed for 14 products", instead of guessing. The reason given is that a wrong compatibility claim generates returns.